# Troubleshooting: Claude Seems Unaware of a Recent Event

**Symptom.** You ask a Claude model about something recent, and the reply does not reflect the event or gets it wrong.

**Likely cause.** The event may have happened after the model's knowledge cutoff, meaning the date at which its training data ends. Claude models may be unaware of events and information from beyond that date, and they may not answer accurately when asked about them.

**Diagnosis.**

1. Identify the exact model and version you are using. The family name alone is not enough, because Claude Opus 3 and Claude Opus 4.6 have cutoffs two years apart.
2. Find that model's cutoff. Claude Opus 3 has data only up until August 2023. For Claude Haiku 4.5, the training data runs until July 2025. Claude Sonnet 4.6 and Claude Opus 4.6 both reach August 2025, one month beyond Claude Haiku 4.5.
3. Compare the cutoff with the date of the event. If the event is later, the cutoff can account for the gap in the answer.

**Example.** A question about an announcement from November 2025 falls after the cutoffs of Claude Haiku 4.5, Claude Sonnet 4.6, Claude Opus 4.6 and Claude Opus 3, so none of the four can be relied on to know it. A question about an announcement from March 2024 falls after the cutoff of Claude Opus 3 only.

**Where to look next.** The Claude Docs include a Models overview page, which gives more detailed information about Claude models.